**Q: The setup for my MCP tunnel mentions "programmatic access". What does that get me, and am I able to use it?**

Programmatic access is the recommended way for the stack of an MCP tunnel on Claude Platform (research preview) to authenticate to the Tunnels API, ahead of manual static credentials. You configure Workload Identity Federation while creating the tunnel. The stack then mints short-lived API tokens from your identity provider and retrieves the tunnel token without your involvement. It also generates and registers the CA certificate. You qualify only if all three of these hold:

1. You have permission to manage federation rules.
2. An OIDC issuer is registered.
3. A federation rule carries the `workspace:manage_tunnels` scope.

Otherwise, use manual authentication.